**`user_profile_billing_not_authorized` and the 10-second exception**

`user_profile_billing_not_authorized`, a `403` in Claude Platform OAuth linked billing (beta), can appear briefly on a connection that was just made. A connection is the record tying a customer's Claude organization to one of your user profiles. New ones usually work immediately, though one can need about 10 seconds after the code exchange. In that window, wait until roughly 10 seconds have elapsed since the exchange, then send the request one more time. Outside it, repeating a request refused with `402` or `403` achieves nothing while the cause remains.